How short can a browser use declaration in the Claude Messages API be? One field is enough:

```json
{ "type": "browser_toolset_20260801" }
```

Member tool names come from the date-stamped string, and additional members require a newer one, which is why `name` must be left out. You may add `configs`, `cache_control` or `allowed_callers` (whose sole permitted value is `["direct"]`), though none is required. The computer use client toolset, `computer_toolset_20260801`, follows identical rules.